**A social-login sign-in with no feed entry**

A member signs in through social login, and no matching activity shows up. After November 13, 2026, that was the expected result if the parent organization had not verified the domain of the member's email address. Email-link sign-ins, sign-outs, and account deletions were limited the same way. The fix was to verify the domain, after checking how doing so can affect SSO. The limit applied to the Compliance API's Activity Feed.